**I'm new to enterprise search tools. Can I just ask Zoom Agentic Search a question in ordinary words?**

Yes, plain language is how you query it. Zoom Agentic Search, an AI enterprise search product powered by Claude and listed on the Claude Marketplace, takes a natural-language question, meaning one phrased the way you would say it to a colleague, and returns a synthesized response. That response is drawn from four kinds of material: your meetings, notes, chat threads and documents. You could ask, for example, what a project team discussed about its schedule, and you would ask it directly within Claude.